# Questions from platform teams: end-customer programs with Claude API user profiles

End customers are the customers who use Claude through your product or platform. User profiles give each of them an ID that lets Anthropic tell their Claude API traffic apart. These questions come up when end customers ask for more than basic access.

**An end customer wants to use the Cyber Verification Program through our platform. What do we do?**

Send them a link to the Verification Portal. That is the route for an end customer who wants to use an Anthropic program, such as the Cyber Verification Program, through your platform.

**Can we offer Enterprise Frontier Safeguards to our customers?**

An organization that accepts the Enterprise Frontier Safeguards (EFS) terms can offer EFS to its end customers.

**We want to offer zero data retention. What does that add to setup?**

If you offer end customers zero data retention (ZDR) in promptable offerings on certain models, you first accept terms covering their traffic. After that, you check which end customers are eligible and divide your traffic into workspaces.

**Does that change if we reach Claude through a cloud platform?**

Yes. An organization on a cloud platform that plans to offer ZDR should begin by asking its account team whether it can offer it.

**Must our user profile code be finished before we start on ZDR?**

No. The ZDR work can start before you have finished creating profiles and before you have checked that requests carry a user profile ID.